Out of TypeScript habit, a front-end engineer types `email.receivedAt` and `email.body` while drafting a one-click email task for the email-agent demo in anthropics/claude-agent-sdk-demos. A reviewer points out that these names match nothing in the demo's examples.

The demo calls these tasks actions. In the example action templates, the emails that `context.emailAPI.searchWithGmailQuery` returns are read through snake_case fields: `message_id`, `subject`, `body_text`, `from_address` and `received_at`. Inside an action's `handler` function, the engineer's code should read them this way:

```typescript
const emails = await context.emailAPI.searchWithGmailQuery(query);
for (const email of emails) {
  const date = new Date(email.received_at).toLocaleDateString();
  context.log(`${date} ${email.from_address}: ${email.subject}`);
  const text = `${email.subject} ${email.body_text}`.toLowerCase();
  await context.starEmail(email.message_id);
}
```

The examples pass `message_id` to operations such as `addLabel` and `starEmail`, use `received_at` for sorting and dates, and check `from_address` against customer domains.